PR Review Toolkit, Anthropic's plugin of six pull request review agents, names two companions in its README's notes on workflow integration. One is build-validator, which runs the build and tests before review. The other is project-specific agents: a project's own custom agents can be combined with the plugin's. The README says the plugin "works great with" both.